Ravi, a frontend developer, uses Claude Code inside VS Code. One morning sign-in shows an error, and later his company session has ended. Once he is working, he wants to see what Claude sent to an MCP server and to inspect a screenshot that looks too small in the preview.

Claude Code 2.1.336 added a VS Code control for each. The sign-in screen's error box has a "Try again" button, which checks again whether Claude Code starts and who is signed in. The error shown after an organization's sign-in has ended has a "Sign in again" link. In the extension's new look, MCP tool rows have a "Request" control that shows what Claude asked the server, and the image preview has an "Open in editor" button that shows a screenshot at full size in an editor tab.